Entering litigation material into an AI tool does not on its own waive work-product protection, and litigation preparation done with AI assistance is covered by that protection, according to four courts. Legal teams considering Claude should note the limits that Anthropic attaches as of June 2026: no appellate court issued these rulings, other jurisdictions could come out differently, and deployment choices are best discussed with one's own counsel. The four decisions are *Assini v. Hayward* (N.Y. Sup. Ct.), *Morgan v. V2X* (D. Colo.), *Tate Group Automotive v. Legacy Automotive Capital* (Tex. Bus. Ct.), and *Warner v. Gilbarco* (E.D. Mich.).